**Why writing to `/dev/tty` fails in a Claude Code hook**

A hook script that tries to ring the bell, set the window title, or raise a desktop notification by writing to `/dev/tty` won't succeed in Claude Code, since hooks have no controlling terminal. Windows lacks `/dev/tty` altogether. The working route is to return the escape sequence in the hook's JSON and let Claude Code write it using its own terminal write path, which avoids races and functions on Windows too. The field for this is `terminalSequence`.